"No material specification found; the drawing title block references SPEC-QS-114 which is not in the library" is the kind of gap report that can be acted on without further investigation, unlike "material spec missing." Every item absent from a supplier RFQ (request for quote) package is held to that standard and described by what it is, why it matters and where it should have come from. The list is produced in Step 7 of `supplier-quote-request` in Anthropic's Claude for Manufacturing plugin, and the skill describes it as the output that gets used most.